**Q: Keyboard shortcut for undoing a few turns in Claude Code?**

Press **Esc** twice. That opens the rewind menu, which is where you pick the point in the conversation to go back to. If you'd rather type, this command opens it too:

```
/rewind
```

Whichever way you get there, select the point before things went sideways. Rewinding in Claude Code rolls back the conversation together with the file changes Claude made along the way. It relies on checkpointing, which happens automatically, so you don't have to configure anything before using the menu.